An investor researching developer tools wants to know whether paying customers actually move to new models when they are offered, or simply stay with what they had. One data point comes from Sourcegraph, the code intelligence company behind the AI coding assistant Cody. According to Anthropic's case study, Sourcegraph saw roughly 55 percent of Cody Pro users switch their default model to the new Claude 3 models in the month following the launch. The Claude 3 family consisted of Haiku, Sonnet and Opus, and Sourcegraph made it accessible on every Cody plan in 2024. When citing the number, she should keep its limits attached: it is a rough figure, it covers users of the Cody Pro plan, and it measures the first month after launch.